**Which two limits apply to each shell call in Anthropic's orchestration mode example, and what are the values?**

One limits time and the other limits size. The Python constants are:

```python
BASH_TIMEOUT_SECONDS = 60
TOOL_RESULT_MAX_CHARS = 8000
```

The first goes to `subprocess.run` as `timeout=BASH_TIMEOUT_SECONDS`. When a command overruns, the `run_bash` function catches `subprocess.TimeoutExpired` and returns a timeout message flagged as an error result. The second applies after stdout and stderr have been joined and stripped of surrounding whitespace: text beyond 8000 characters is cut, which keeps a runaway command from flooding the context window. Neither limit restricts what a command is allowed to do, because the example runs bash locally with no sandbox.